`Cleanup()` is the shutdown function in the Zoom plugin's Windows Video SDK session join example. Provided the global SDK pointer `g_sdk` is set, it leaves the session when the `g_inSession` flag shows that one is active, calls `cleanup()`, destroys the SDK object and nulls the pointer.

```cpp
void Cleanup() {
    if (g_sdk) {
        if (g_inSession) {
            g_sdk->leaveSession(false);
        }
        g_sdk->cleanup();
        DestroyZoomVideoSDKObj();
        g_sdk = nullptr;
    }
}
```